**Troubleshooting rate limit fields in the Python Agent SDK**

**Symptom: reading `status` directly on a `RateLimitEvent` fails.**
The event dataclass has only `rate_limit_info`, `uuid` and `session_id`. The current state is one level down, in the `RateLimitInfo` object, so read `message.rate_limit_info.status`.

**Symptom: a lookup table keyed by window raises `KeyError`.**
`rate_limit_type` tells you which rate limit window applies, and it has five defined values plus `None`. A table that handles only the five-hour and seven-day windows misses three of them. Cover the full set and supply a default:

```python
WINDOW_LABELS = {
    "five_hour": "Five-hour window",
    "seven_day": "Seven-day window",
    "seven_day_opus": "Seven-day window (Opus)",
    "seven_day_sonnet": "Seven-day window (Sonnet)",
    "overage": "Overage window",
}


def window_label(info):
    return WINDOW_LABELS.get(info.rate_limit_type, "Window not reported")
```

**Symptom: the application can't say whether pay-as-you-go overage is available.**
Overage is reported separately on `RateLimitInfo`. Check `overage_status`, which uses the `RateLimitStatus` type (`"allowed"`, `"allowed_warning"` or `"rejected"`) and is filled in if applicable. For an explanation of why overage is unavailable, read `overage_disabled_reason`, which applies if status is `"rejected"`.

**Symptom: the overage row shows the wrong reset time.**
The Unix timestamp for the overage window is `overage_resets_at`, a different field from `resets_at`.

**Symptom: formatting an overage field crashes on `None`.**
All three overage fields are optional and default to `None`. Test each one before formatting it.